A failure spot-check is a short manual review done before the first full pass of an eval on Claude Platform. The developer reads a handful of outputs that the grader (the scoring function) marked wrong and decides whether each verdict was deserved. The threshold is roughly one in ten: when more than that share look like grader mistakes, the grader gets fixed first. Skipping the fix means the results partly show which variant happens to fit the grader's blind spots.